Swapping in a fresh GitHub token for a repository already mounted on a Claude Managed Agents session takes two Go SDK calls. The first lists the session's resources to get the repository's resource ID. The second sends the new token, with that resource ID placed after `ctx` and the session's ID placed in `SessionID`.

```go
listed, err := client.Beta.Sessions.Resources.List(ctx, session.ID, anthropic.BetaSessionResourceListParams{})
if err != nil {
    panic(err)
}
_, err = client.Beta.Sessions.Resources.Update(ctx, listed.Data[0].ID, anthropic.BetaSessionResourceUpdateParams{
    SessionID:          session.ID,
    AuthorizationToken: "ghp_your_new_github_token",
})
```

The call that applies the token is `client.Beta.Sessions.Resources.Update`.